**Q: I installed the Diversion plugin for Claude Code. It starts recording my sessions automatically, right?**

No. The Diversion plugin, which links Claude Code conversations to commits in Diversion and synced Git repositories, has session recording off by default. Enabling it takes three steps. First, run this command:

```
/plugin configure diversion@diversion
```

Second, turn on the option labeled "Record sessions". Third, restart Claude Code. The restart is part of the procedure, so do it after changing the setting. Until you make this change, the default holds and session recording stays off. The plugin also requires dv.